Consent to individual recording is reported in the Zoom Video SDK for Web through a `state` field that can hold `'Ask'`, `'Accept'` or `'Decline'`. The same field can instead hold a `RecordingStatus`, whose listed values are `Recording`, `Paused` and `Stopped`. A `userId` number may accompany the state, but a handler cannot assume it is present. The Zoom plugin in the anthropics/knowledge-work-plugins repository documents this event under the name `individual-recording-change`.

```javascript
client.on('individual-recording-change', (payload) => {
  if (payload.state === 'Ask') {
    console.log(payload.userId); // optional field
  }
});
```